Players of a text adventure built on the Claude API report that, deep into a session, one move suddenly takes much longer than the rest. The game uses compaction, which replaces older turns with a summary the model writes on the server, and it triggers at a token threshold.

That trigger explains the stall. The request that crosses the threshold writes the summary first, so the player who sent that move waits for an extra generation.

Where an on-demand form of compaction is available, the game can avoid the pause. It sends a separate request in the background while there is still room in the context, that request returns the summary, and no turn waits. The developer should confirm availability in the Compaction documentation. Because the summary changes what the model sees, recall of earlier story details needs checking on an eval.